`compact-2026-09-04` alone is not enough for a Claude API request that combines compaction with `thinking.block_binding.prefix_mismatch_behavior`. That setting chooses what happens when a sent-back thinking block fails the prefix check against its conversation, and it requires a second beta header, `thinking-binding-controls-2026-08-01`. The second header is added to the compaction header and does not replace it. In the Python SDK, the list below is passed as `betas=BETAS` to `client.beta.messages.create`:

```python
BETAS = ["compact-2026-09-04", "thinking-binding-controls-2026-08-01"]
```